A greenhouse-controller developer launches an agent run from a folder that turns out to be read-only. Each Claude worker finishes its analysis, and then the save step throws and the finished analysis is lost.

In Anthropic's orchestration mode example for the Claude API (Python SDK, `claude-opus-5-6`), the journal, a JSON file that records subagent results for reruns, never costs computed work. The `journaled` helper wraps its write in `try`, prints any `OSError` to stderr and still hands back the result:

```python
except OSError as error:
    print(f"[journal] write failed: {error}", file=sys.stderr)
return result
```

Reading is equally tolerant. A file that cannot be opened or parsed counts as an empty journal:

```python
def _load_journal() -> dict:
    try:
        with open(JOURNAL_PATH) as file:
            return json.load(file) or {}
    except (OSError, json.JSONDecodeError):
        return {}
```